**A note to a new teammate: how our PHP code tells the Claude API which workspace to use**

Welcome aboard. Our Claude API key isn't scoped to one workspace, so the PHP code names the workspace itself, and you will see it done in two ways with the Claude API PHP SDK.

The default lives in a middleware, a function that receives each outgoing request, may change it, and passes it to `$next`:

```php
use Anthropic\Client;
use Psr\Http\Message\RequestInterface;
use Psr\Http\Message\ResponseInterface;

$workspaceMiddleware = function (RequestInterface $request, callable $next): ResponseInterface {
    if (!$request->hasHeader('anthropic-workspace-id')) {
        $request = $request->withHeader('anthropic-workspace-id', 'wrkspc_...');
    }

    return $next($request);
};

$client = new Client(requestOptions: ['middleware' => [$workspaceMiddleware]]);
```

Notice the `hasHeader()` check. Our default is written only onto requests that arrive without an `anthropic-workspace-id` header, and a request that has one passes through unchanged.

The second way is the `workspaceID:` argument of `create()`. Use it when one particular call belongs to a different workspace. It takes precedence over the middleware's header, so you don't need a second client for that case. A small script with no middleware can rely on it entirely, provided that every `create()` call passes it.

You may be tempted to simplify all this by moving the header into the client's `extraHeaders`. Please don't. We use the SDK's tool runner and its Managed Agents methods, and both send `extraHeaders` of their own, which replace the ones on the client. The workspace header would be missing from those requests. A header set in middleware reaches them, along with every other request from that client.